When skill-creator's blind comparator judges two outputs, it refers to them as A and B and records the verdict in a JSON file. The chosen label goes in `winner` and the explanation in `reasoning`, while `rubric`, `output_quality` and `expectation_results` each hold an entry for A and an entry for B. The schemas reference for skill-creator in the anthropics/claude-plugins-official repository names this file `comparison.json` and places it in the grading directory:

```
<grading-dir>/comparison-N.json
```